**`exclude_tools` and its spellings across SDKs**

`exclude_tools` takes a list of tool names that tool result clearing, a strategy of the Claude API's context editing beta, must leave alone. Java and PHP spell it `excludeTools`, while C# and Go use `ExcludeTools`. It is the fix when Claude loses something it needs from a particular tool's results. A Python edit looks like this:

```python
context_management={
    "edits": [
        {
            "type": "clear_tool_uses_20250919",
            "exclude_tools": ["web_search"],
        }
    ]
}
```

Results from a listed tool are never cleared, so they go on occupying context. The request needs the beta `context-management-2025-06-27`.